# Doctolib's adoption of Claude Code, stage by stage

This outline follows Anthropic's case study of Doctolib, the European healthcare platform, which gives exact dates for only some stages.

**The motive.** Doctolib brought in Claude Code to handle documentation, tests, pull request reviews and technical debt. According to Staff Product Manager Jean-Claude Kuo, such repeatable tasks were taking valuable engineering time away from complex healthcare challenges.

**Pilot and rollout.** Thirty engineers piloted the tool before the whole development team received it. Engineers onboard themselves in under five minutes from VS Code, JetBrains or the command line, pulling the platform team's shared repository of prompts, custom commands and subagents at setup.

**Early automation.** The team replaced its entire legacy visual regression testing infrastructure using Claude Code. "We completed the migration in hours, not weeks," said Staff Engineer Nicolas Klarman. Workflows that had run for more than a year by the time of the case study included a scheduled job updating technical documentation with every code change and automated Claude reviews on the main infrastructure repository.

**A new default model.** A/B tests on a set of real tasks compared models for Doctolib's remote coding agents. Claude Opus 5.5 gave clearly better results than Sonnet 5.0, the previous default, at 2.5 times lower cost per pull request. It became the agents' default and the favored model for high-impact tasks.

**January to September 2026.** The average engineer handled 47% more pull requests, and change lead time fell by 25%.

**Stated next steps.** Doctolib was replacing line-by-line review with a risk-based model, in which AI judges how much scrutiny a change requires, with deployment and validation to follow. Mike Aidane, VP of Platform Engineering, called the vision a "software factory" where agents write most of the code while engineers build and maintain the agentic loops.